When a preserved-thinking test always sends `prefix_mismatch_behavior` and the Claude API nevertheless answers with a `thinking_mismatch_allowed` entry, the field cannot have reached the API, since such entries go only to requests that lack it. Something on the way removed it. No verdict is possible for that turn, and the run is inconclusive. The replay script `drop_block_probe.py` applies this reasoning to the `input_transformations` array (beta header `thinking-binding-controls-2026-08-01`). It also prints `WARN` for a `reason` outside `prefix_binding_mismatch`, `model_binding_mismatch` and `organization_binding_mismatch`.